**Reviving a stalled recipe project**

A meal-kit startup packaged its recipe-formatting know-how for Claude some time ago, then paused the work. The engineer picking it up finds the string `skills-2025-10-02` in the old code and is unsure which endpoint to target or how to bring the integration up to date.

The code concerns Agent Skills, each of which is a folder with a `SKILL.md` file. On the Claude API, the Skills API is served at `/v1/skills`. Anthropic publishes migration steps from `skills-2025-10-02`, so the engineer has a defined path and does not have to update the calls by trial and error.

One guide holds both the usage of `/v1/skills` and the migration steps, and it can be fetched as Markdown:

```bash
curl https://platform.claude.com/docs/en/build-with-claude/skills-guide.md
```